Choosing how to extend Claude Code starts from the need. To supply Claude with extra instructions and executable commands, write a skill. To have a task run in an isolated context, use a subagent. To bundle extensions for sharing across projects, build a plugin. To make a shell command run automatically at a given point in Claude Code's lifecycle, configure a hook.